Lucia's team runs Claude Code on Amazon Bedrock. Watching her status line, she sees the counts of tokens written to and read from cache sitting at zero turn after turn, and she starts suspecting her own settings.

The cause may be the model she chose. Prompt caching lets the API reuse the prefix, the unchanged start of a request, instead of reprocessing it. On Amazon Bedrock three things vary by model: whether prompt caching is supported, the minimum prefix length that can be cached, and whether the one-hour time to live (TTL) is available.

When cache token counts stay at zero, she should check the supported models, regions, and limits in Amazon's Bedrock prompt caching documentation: https://docs.aws.amazon.com/bedrock/latest/userguide/prompt-caching.html#prompt-caching-models. The same check matters before she sets `promptCacheTtl` to `1h` (Claude Code v2.1.242 or later), since the hour depends on the model.